**Decision guide: choosing a skill in the Product Legal plugin**

The Product Legal plugin in the Claude marketplace offers reviews at different depths. Two of the skills below, is-this-a-problem and launch-review, work from your risk calibration, the standard for risk that the plugin has learned from you.

**Is it a quick question?** Choose is-this-a-problem. It is built for the short Slack question and answers fast by pattern-matching against your calibration. Saying "quick question", "can we do X" or "is this a problem" triggers it.

**Does a whole launch need review?** Choose launch-review. It performs a full review of the launch against both your framework and your risk calibration. Its triggers include "review this launch", "legal review for [feature]" and "can we ship this".

**Did that launch review turn up something that needs more than a line item?** Choose feature-risk-assessment. It narrows the scope to a single feature or product area and goes deeper there. The analysis is structured, and it covers what could go wrong, how likely that is and how bad it would be.

**Are you in private practice, working across multiple clients or matters?** Add matter-workspace. This skill does no reviewing of its own; it manages matter workspaces. With it you can create a new workspace, list the existing ones, switch between them, close one, or detach to practice level.